A weather data service copied a sample registration request for its Amazon S3 bucket and left `"region": "us-east-1"` in place, although the cloud team built the bucket elsewhere. Later, activating the bucket fails.

The mismatch explains it. With customer-owned storage in Enterprise Frontier Safeguards (beta), a workspace's Sealed Safety Data lives in a bucket in your own cloud account, and you register that bucket through the Admin API as External Storage. The `provider_config` object identifies the bucket, and its `region` field has two requirements: it names the AWS region where the bucket actually sits, and that region is among those Anthropic supports. A bucket located outside the stated region can't be activated.

Before sending a registration, the developer should confirm the bucket's real region with the cloud team and check that Anthropic supports it.